**Q: What counts as a "Claude for Work" account? Is Max one?**

Max is not. A Claude for Work account is an account on either the Team plan or the Enterprise plan. A commercial customer creates it, and Anthropic's Commercial Terms of Service govern it. Claude Max sits with Claude Free and Claude Pro among Anthropic's consumer products, which are handled separately. The label matters because it tells you which data roles apply: on Team and Enterprise, the Commercial Terms of Service make the customer the Controller of the data that its Users submit, with Anthropic processing that data on the customer's behalf.